**Dashboard showed a prompt cache miss right after last night's deploy. The only diff: Claude Sonnet 4.6 went from `budget_tokens` to adaptive thinking plus effort. Bug?**

That miss is normal. On the Claude API, the thinking settings form part of the cached prompt. Your deploy replaced extended thinking (`thinking.type` of `"enabled"` with a fixed `budget_tokens`) with adaptive thinking (`thinking.type` of `"adaptive"`, depth set by `output_config.effort`). Because those settings changed, the first request after the change doesn't match the cached prompt, even with identical messages.

The same effect applies in reverse. If you roll back on Claude Sonnet 4.6 or Claude Opus 4.6 by restoring the budget between turns, the next request misses the cache as well, so account for that before toggling between the two modes.